**Troubleshooting: `model_does_not_support_mid_conversation_system` in Claude Managed Agents**

**Symptom.** A request to `POST /v1/sessions/{id}/events`, the endpoint for sending events to a Managed Agents session (called as `client.beta.sessions.events.send` in the Python SDK), contains a `system.message` event. The event is rejected with the validation error `model_does_not_support_mid_conversation_system`.

**Cause.** The `system.message` event, which appends system-level context to a session already under way, is limited to certain models, and the agent's primary model is not one of them.

**Check the model.** These models accept the event:

- Claude Fable 5.2, Claude Fable 5.1 and Claude Fable 5
- Claude Mythos 5.2, Claude Mythos 5.1 and Claude Mythos 5
- Claude Opus 4.8 and later
- Claude Sonnet 5.5 and later
- Claude Haiku 5.5

Read Sonnet version numbers carefully. Claude Sonnet 5 is unsupported, while Claude Sonnet 5.5 is supported.

**Check the right model.** In a session with subagents, their models play no part in the decision. The event lands only on the primary thread, so the platform looks only at the primary model. An agent whose primary model is Claude Sonnet 5 gets this error even when a subagent runs on Claude Opus 4.8. The reverse arrangement passes the model check.

**Fix.** Use an agent whose primary model appears in the list. Instructions known before a session begins can go in the agent definition's `system` field, which sets the top-level system prompt. That prompt cannot change during the session, and a `system.message` adds to it without replacing it.